**Raw data and model specifications from the Owkin connector**

The Owkin connector lets Claude retrieve the raw data underlying Pathology Explorer's insights for independent verification or downstream analysis, for example by exporting a patient's breakdown of all cell types in parquet format. Claude can also query the technical specifications of this Owkin model, including the supported cell types and the pan-cancer training dataset, so a researcher can make sure the model is appropriate for the research question.